**Q: Which env var names won't Claude Code expand in a remote MCP server's URL or headers?**

Three groups of credentials read as empty in a remote server's `url` and `headers`:

* Credentials for Claude Code itself, for example `ANTHROPIC_API_KEY` and `ANTHROPIC_AUTH_TOKEN`.
* Cloud provider credentials, for example `AWS_BEARER_TOKEN_BEDROCK`.
* Other credentials carried in your environment, for example `HTTPS_PROXY` and `NPM_TOKEN`.

These names are examples of each group, so don't treat them as the full list. A variable outside the covered set expands normally: `API_KEY` is one such name, and `Bearer ${API_KEY}` in a header reaches the server with your key filled in.